**Folders and Add folder in the Claude Desktop Code tab**

**Folders** and **Add folder** are the two ways to add folders to a local or SSH session in the Claude Desktop Code tab. **Folders** is part of a saved environment: fill it in when creating or editing the environment, then start the session from that environment. **Add folder** works during a running session and is reached by clicking **+** next to the prompt box. A folder added that way gets no worktree (isolated copy); Claude works in the folder itself.